# Code review: response handling after a move to Claude Sonnet 5.6

The pull request switches a tool-using assistant to `claude-sonnet-5-6` on the Messages API. This Python SDK line remains from the old version:

```python
print(response.content[0].text)
```

**Comment 1: position zero is not reliably text.** Any Claude Sonnet 5.6 response may open with `thinking` blocks, which are content blocks for the model's thinking. Whenever one comes first, `content[0].text` breaks. Select blocks by their `type`.

**Comment 2: look at why the response ended.** Sonnet 5.6 counts thinking toward `max_tokens` and bills it as output. A response can therefore end with `stop_reason: "max_tokens"` before it contains any text, and a loop over text blocks would print nothing. A suggested replacement covering both comments:

```python
if response.stop_reason == "max_tokens":
    print("Output limit reached; text may be missing")

for block in response.content:
    if block.type == "text":
        print(block.text)
```

**Comment 3: filter for display only.** Please don't reuse that text-only filter when the tool-use loop builds its next request. Each `thinking` block has to go back to the API unchanged, and that includes the empty ones. Empty blocks will be common here, since a Sonnet 5.6 `thinking` block carries only a signature, without text, by default.

**Comment 4: leave the history alone too.** Returning a thinking block triggers the API's prefix check, which confirms that the system prompt, the tools and every earlier message match what preceded the block. If any of them differs, the default result is a 400 error saying the block is "bound to a different conversation".